The director of a core facility has three unrelated jobs this week: sequencing runs waiting to be processed, instrument files that need a standard format, and a decision about which research question her group should pursue next.

Each job maps to a skill in the bio-research plugin from Anthropic's anthropics/knowledge-work-plugins repository. The Nextflow Pipelines skill runs nf-core pipelines for RNA-seq, WGS/WES and ATAC-seq, which covers the sequencing backlog if her runs are of those types. The Instrument Data Converter skill converts lab instrument output to Allotrope ASM format. The Scientific Problem Selection skill is a systematic framework for choosing research problems.

The plugin's `start` skill, which orients researchers, suggests requests for each: "Set up an RNA-seq pipeline", "Convert my instrument data to Allotrope format" and "Help me evaluate a new project idea".